# Code review: a telemetry destination check on Claude Platform on AWS

The submitted Bash script tests a telemetry destination up to three times and reports whether delivery works.

```bash
run_test() {
  curl -s "$@" https://aws-external-anthropic.$AWS_REGION.api.aws/v1/organizations/telemetry_destinations/$DESTINATION_ID/test \
      -X POST \
      -H 'anthropic-version: 2026-10-21' \
      --aws-sigv4 "aws:amz:$AWS_REGION:aws-external-anthropic" \
      --user "$AWS_ACCESS_KEY_ID:$AWS_SECRET_ACCESS_KEY" \
      -H "x-amz-security-token: $AWS_SESSION_TOKEN" \
      -H "anthropic-workspace-id: $ANTHROPIC_AWS_WORKSPACE_ID"
}

for i in 1 2 3; do
  code=$(run_test -o /dev/null -w '%{http_code}')
  [ "$code" = "200" ] && echo "delivered" && break
  sleep 2
done
```

**The request is correct.** Claude Platform on AWS takes a SigV4-signed POST to the regional `aws-external-anthropic` host, and `run_test` supplies the signature, the session token and the workspace ID.

**Blocking: the success check is wrong.** The loop discards the body and treats status 200 as delivery. This endpoint returns 200 even when the destination did not answer with a 2xx status, so the script would print "delivered" for a span that never arrived. The outcome is in `result.type`. It is `success` when the destination answered the test span with a 2xx status. Otherwise it is `failure`, and `result.error` holds the reason.

**Blocking: the pause is too short.** Tests of one destination should be 10 seconds apart. With `sleep 2`, the second request may be answered with status 429.

**Suggested loop:**

```bash
for i in 1 2 3; do
  body=$(run_test)
  if [ "$(echo "$body" | jq -r '.result.type')" = "success" ]; then
    echo "delivered"; break
  fi
  echo "$body" | jq -r '.result.error'
  sleep 10
done
```

This version reads the verdict from the body, prints the failure reason and keeps the 10-second interval.